A newsroom's headline-testing service has run on an old Anthropic SDK release for a long time. The team now wants to reach Claude through its Google Cloud project, upgrades to the newest major version, and sees some previously accepted requests rejected.

This behavior has a likely cause in the API version. The newest major versions of the SDKs send API version `2026-10-21`, which rejects some requests that older code sends. Rejected requests need migrating to what that version accepts.

For Claude Models on Google Cloud (Anthropic managed), the Claude API that Anthropic operates and customers reach through a Google Cloud project, the latest release of each SDK is the one to use. The platform's clients, such as `AnthropicGoogleCloud` in Python and TypeScript or `googlecloud` in Go, are in beta. The newsroom should plan the upgrade together with a review of its older request code.